**`POST /anthropic/v1/sessions` on Amazon Bedrock**

`POST https://bedrock.$AWS_REGION.amazonaws.com/anthropic/v1/sessions` is the Create Session endpoint of Managed Agents (beta) on Amazon Bedrock. A successful call creates a session for an agent and returns the session object with a 200 response. `$AWS_REGION` in the host name stands for the AWS Region. Anthropic's example request carries three headers in addition to its AWS authentication:

```bash
-H 'Content-Type: application/json' \
-H 'anthropic-version: 2026-10-21' \
-H 'anthropic-beta: managed-agents-2026-04-01'
```

The endpoint lists both `anthropic-version` and `anthropic-beta` as optional headers.